Exit status `1` around a key replacement on the beta Access Transparency log can mean the verification tool's release lacks the key now signing checkpoints. The failure persists until the release matching that key is run. Teams with their own verifier prepare ahead of time by recording the new key's fingerprint along with the date it takes over. Teams using Anthropic's tool time their upgrade for that day itself, known as the switch date, when the new `axt-verify` release is published.